According to Anthropic's guide "The AI Investment Firm", traders can put cross-asset questions to Claude in plain language. Claude handles such a question in three steps. It pulls prices through market-data connectors, then runs the calculations in code with the pricing tools, and finally writes up the result for the trader who asked.